**Q: Our organization uses customer-managed encryption keys. I added a plugin to a Claude Code agent proxy profile, but `plugin_ids_added` came back empty. Did the change not get saved?**

An empty list does not show that. In the Compliance API feed (`GET /v1/compliance/activities`), the `ccr_agent_proxy_profile_updated` activity uses `plugin_ids_added` to list the plugins an update added to the profile, with values like "plugin_01HX...". The IDs are in sorted order, with at most 100 entries. The list is empty when the update added no plugin, but it may also be empty for an organization that uses customer-managed encryption keys, or when it is not known whether the organization does. Check `plugin_ids_incomplete` on the same activity, which indicates when the list may be incomplete.